**Briefing: why CI load at Anthropic grew 25x in six months**

*The report.* Anthropic published "Agentic coding is straining CI. Here's how we scaled test impact analysis at Anthropic" by Sachin Malhotra on September 14, 2026. It reported that the company's continuous integration (CI) job volume had increased 25x over six months. The test selection service, which decides which tests run on each change, was patched three times before a sustainable redesign.

*Code volume.* According to Malhotra, Anthropic engineers on average shipped 8x as much code per quarter as they did from 2021-2025. Claude authored 80% of that code and also played a large role in reviewing and approving pull requests (PRs).

*What drove the 25x.* Faster writing and faster PR review shifted pressure onto CI. The number of tests across the codebase also grew 10x, while only a nominal number of engineers were added. Malhotra cautions anyone multiplying these figures that not every test runs on every PR at Anthropic.

*His conclusion.* Malhotra's main lesson is to "always plan for the exponential." Buying bigger machines, parallelizing processes and restarting the service are common techniques, and he argued that each bought a fraction of the time it did a year earlier. Overhauling and redesigning a service also takes a fraction of the time, and he considers it much more sustainable now that writing code is no longer the bottleneck.

*His forecast.* He anticipates that horizontally scaled test selection architecture, which spreads the work across many workers, will become industry standard as teams running agents create both more PRs and more tests.